A solar installer's software asks Claude for two things after each site visit. One is a record that the quoting system reads automatically, and the other is a narrative write-up for the crew lead. The developer used identical wording to introduce both formats and is unsure how firm it should be.

In an Agent Skill, the instructions that Claude reads from `SKILL.md` when they become relevant, the template pattern supplies the output format, and its strictness should match the need. Strict requirements, such as API responses or data formats, get an absolute lead-in:

```markdown
ALWAYS use this exact template structure:
```

Where adaptation is useful, the lead-in leaves room for judgment:

```markdown
Here is a sensible default format, but use your best judgment based on the analysis:
```

The template itself follows either line. The quoting record is a data format, so it takes the first wording. The crew write-up varies with each roof and takes the second.